**I'm new to MCP. What does a complete authenticated request to a remote server actually look like on the wire?**

Here is an example under Model Context Protocol (MCP) version 2026-07-28, in which a client asks a protected server for its tools. The bearer token travels in the `Authorization` header. Two further headers, `MCP-Protocol-Version` and `Mcp-Method`, carry the version and the method name. The body is JSON-RPC 2.0, and its `_meta` object holds the protocol version, the client's name and version, and the client's capabilities.

```http
POST /mcp HTTP/1.1
Host: mcp.example.com
Authorization: Bearer <access-token>
Content-Type: application/json
Accept: application/json, text/event-stream
MCP-Protocol-Version: 2026-07-28
Mcp-Method: tools/list

{
  "jsonrpc": "2.0",
  "id": 1,
  "method": "tools/list",
  "params": {
    "_meta": {
      "io.modelcontextprotocol/protocolVersion": "2026-07-28",
      "io.modelcontextprotocol/clientInfo": {
        "name": "ExampleClient",
        "version": "1.0.0"
      },
      "io.modelcontextprotocol/clientCapabilities": {}
    }
  }
}
```

Replace `<access-token>` with a token issued by that MCP server's authorization server.